**Q: Weird one. My `ant` CLI request succeeded, but it seems to have gone to the regular Claude API, even though I configured Claude Models on Google Cloud (Anthropic managed). How is that possible?**

Check how old your `ant` CLI is. A version without support for Claude Models on Google Cloud (Anthropic managed) ignores the `ANTHROPIC_GOOGLE_CLOUD_*` environment variables, including `ANTHROPIC_GOOGLE_CLOUD_PROJECT` and `ANTHROPIC_GOOGLE_CLOUD_WORKSPACE_ID`. It then does one of two things. If you have set up any other credential, it sends the request to the Claude API with that credential, which fits what you saw. The other possible outcome is an authentication error.

Install or update the `ant` CLI to the latest version before you use it in place of an SDK, and run the request again.